A genealogy site's research agent, running on `claude-opus-5-6`, starts a record search that takes minutes. Its developer expected the Claude Messages API to pause by itself until the search ended. Instead, a response came straight back asking for something named `wait`.

That is how async tools work. The application answered the slow call with a `tool_result` whose `status` is `"running"` and declared the wait tool (`wait_20261101`) in `tools`. Claude calls that tool just as it calls any tool the application runs. The response has `stop_reason: "tool_use"` and includes a block like this one:

```json
{ "type": "tool_use", "id": "toolu_02", "name": "wait", "input": { "timeout_seconds": 120 } }
```

The agent loop therefore needs a branch for `name` equal to `wait`. The waiting happens in the application, which later answers `toolu_02` with an ordinary `tool_result`. Async tools require no beta header of their own.